**Conversation history breakpoint: how to write it (Claude Messages API)**

The conversation history breakpoint in Claude prompt caching is a `cache_control` field on a block of the final user message. That message's `content` is written as a list of blocks so that a block can hold the marker:

```python
{
    "role": "user",
    "content": [
        {
            "type": "text",
            "text": "Yes, please tell me about the Perseverance rover specifically.",
            "cache_control": {"type": "ephemeral"},
        }
    ],
}
```

On each later request the marker moves to the new final message. Earlier messages in the history may contain `tool_use` and `tool_result` blocks. The snippet is one entry of `messages` in the Python SDK.